**Reaching for the wrong key**

A developer building a crossword-editing tool has an API key that Anthropic issued. After a colleague sets up self-hosted Claude Managed Agents on the company's machines, he assumes that the same key will authenticate his app to the new server.

It won't, because Anthropic issues none of the credentials that this server accepts and holds none of them. Each accepted credential has one of three origins:

1. You set or created it.
2. Your identity provider issued it.
3. The server generated it itself. One example is the token that it hands a worker with each piece of work, a worker being the program that runs the agent's shell and file tools.

So he asks his colleague which of the company's own credentials the app should use, or he signs in through the identity provider if single sign-on is configured.